**Worked example: checking a session-join design against the Zoom React Native skill**

Suppose a developer has installed the partner-built Zoom plugin from the anthropics/knowledge-work-plugins repository and writes: "I need a react native session join screen. My plan is to create the JWT inside the app, and to update the screen only from the user's button taps."

*The relevant skill.* The wording "react native session join" is one of the trigger phrases listed by the plugin's `zoom-video-sdk-react-native` skill, which covers Zoom Video SDK in React Native apps. Its other listed triggers are "react native video sdk", "zoom react native video sdk", "@zoom/react-native-videosdk", "custom video react native" and "zoom videosdk react native". The skill's metadata also carries `user-invocable: false`.

*The token plan.* Creating the JWT (JSON Web Token) in the mobile app conflicts with one of the skill's core notes: "JWT generation must stay backend-side." The corrected design moves generation to the developer's backend. The skill's Session Join Pattern example, `examples/session-join-pattern.md`, is the page for the tokenized join flow.

*The UI plan.* A screen that ignores SDK events also falls short of the skill's guidance, which says that event-driven design is required for robust UI state. The Event Handling Pattern example, `examples/event-handling-pattern.md`, is summarized as "event listener to state routing". In the corrected design, the app registers event listeners and routes what they receive into its state.

*Result.* Two changes follow from the skill's notes: the JWT is produced on the backend, and the screen's state is fed by event listeners.